Dream pricing in Claude Managed Agents has two ingredients. The rate is the standard API token rate of the model selected for the dream, so a job run on Claude Sonnet 5.6 is charged at that model's rates. The volume comes from the input: cost rises roughly linearly with how many sessions are supplied and how long they are. A dream is the research preview job that turns a memory store and past transcripts into a new, reorganized store.